`aws-external-anthropic` is the service name used when a List Sessions request to Claude Platform on AWS is signed with AWS SigV4. List Sessions is the beta Claude API endpoint `GET /v1/sessions`, which returns Managed Agents sessions. The name is the last of four colon-separated parts in the signing string and comes directly after the region:

```bash
--aws-sigv4 "aws:amz:$AWS_REGION:aws-external-anthropic"
```

The same text also begins the hostname, `aws-external-anthropic.$AWS_REGION.api.aws`.